**Q: I've always assumed a subagent's output goes straight to the parent agent with nothing looking at it in between. Still true?**

Not on Claude Code v2.1.210 and later. When a subagent in a Claude Agent SDK application finishes, it produces a final report, which is the message returned to the parent agent that spawned it. Starting with v2.1.210, Claude Code scans that final report for instruction-shaped patterns, and the scan takes place before the parent agent reads the report. The order on those versions is therefore: the subagent finishes, Claude Code scans its report, and then the parent reads it.